**Keeping the main conversation light**

Chiara is refactoring a large scientific codebase, and her Claude Code session fills up with file contents and search results. Three features can move work out of the main context or shrink it.

**Subagents** are isolated workers. Each loads when spawned, with fresh context plus any specified skills, or with the parent conversation in the case of a fork. Their context is isolated from the main session, so a broad search can happen there.

**Hooks** are actions triggered at lifecycle events. They run externally and load nothing, so their context cost is zero unless the hook returns output.

**Code intelligence** connects Claude to a language server. It loads diagnostics after file edits and symbol locations on lookup. The cost is low, and it reduces file reads elsewhere, which helps when Chiara needs to trace where a function is defined.